Rust's Anthropic SDK repository, `anthropic-sdk-rust`, is the single exception in one respect: it has no refusal-fallback examples, the programs also labeled `fallbacks` examples that show how to fall back after a refusal. The Python, TypeScript, Java, Go, Ruby, C# and PHP repositories all include them. The gap is limited to that one topic, since `anthropic-sdk-rust` still ships other runnable programs in its `examples/` directory at `https://github.com/anthropics/anthropic-sdk-rust`.